**GCP workload identity access token** is the credential type to choose on claude.ai when the secrets file of Claude Code's self-hosted Agent Proxy has an entry with `identity: gcp_access_token`. Its field is **OAuth scopes (optional)**. If the entry lists `scopes`, enter only scopes from that list. Leave the field empty only if the entry allows the default scope, `https://www.googleapis.com/auth/cloud-platform`. This entry lists the default scope, so the field can stay empty for it:

```yaml
gcp-access:
  identity: gcp_access_token
  allowed_hosts: [storage.googleapis.com, bigquery.googleapis.com]
  scopes: [https://www.googleapis.com/auth/cloud-platform]
```